# Worked Example: Checking a Draft Records Request Before Emailing Anthropic

A detective who is authorized to gather evidence for an official investigation has drafted an email asking Anthropic, the maker of Claude, for account records. A colleague compares the draft with the information that Anthropic asks law enforcement to include and finds four gaps.

**The location is incomplete.** The draft gives the agency's city and address. Anthropic also asks for the country, the state or province, and the zip or postal code, so the colleague adds those three.

**The contact details are thin.** The detective signed with a name and nothing more. The name is correct to include, because Anthropic wants to know who is handling the matter, whether a detective, an investigator or someone in a similar role. Two related items are absent: that person's phone number and the official law enforcement agency request email address. Both go into the revised email.

**The warrant is mentioned but not attached.** The body of the draft refers to a warrant. Anthropic asks that relevant documentation, such as a subpoena or a warrant, be attached to the request, so the detective adds the document itself.

**The NCMEC report identifier is missing.** This item is conditional, and Anthropic asks for it only when it is applicable. The detective's matter has an NCMEC report associated with it, so that report's identifier belongs in the email. Had no such identifier applied, the detective would have had nothing to add for this item.